A Python developer looking for an SDK method that performs Sign in with Claude (Claude Platform, beta) won't find one, since no SDK covers `auth.claude.com`. The work is done with plain HTTP calls, for which Anthropic's example imports `httpx`. Hashing the PKCE (Proof Key for Code Exchange) code verifier into its `S256` challenge is handled by an `authlib` function in the `authlib.oauth2.rfc7636` module:

```python
import secrets
from authlib.oauth2.rfc7636 import create_s256_code_challenge

code_verifier = secrets.token_urlsafe(64)
code_challenge = create_s256_code_challenge(code_verifier)
```